A research firm's literature-review agent works through long, multi-turn sessions on a self-hosted Claude Managed Agents server. Its model calls are about to go through a proxy that rebuilds each request from an allowlist of known headers and body fields, dropping everything else. The developer wants the model to keep the reasoning from earlier turns.

A model gateway, meaning a proxy that the team runs in front of the model, has two things to pass through in Claude API requests from the server:

* the whole `anthropic-beta` header, with nothing trimmed from it
* the `thinking.block_binding` request field

These let models keep their earlier thinking. The developer adds both to the gateway's allowlist and makes this change before restarting the Claude Managed Agents servers with the new settings.